# Zoom Credentials Compared: S2S OAuth, User OAuth and SDK JWT

The Zoom plugin for Claude, a partner-built plugin in Anthropic's knowledge-work-plugins repository, begins its Token and Scope Troubleshooting triage by asking what kind of app and what kind of token are involved. It lists five app types: Server-to-Server (S2S) OAuth, General App (User OAuth), Chatbot, Meeting SDK and Video SDK. It lists four tokens: the user OAuth access token, the S2S OAuth access token, the bot token and the SDK JWT (JSON Web Token). The guide gives usage advice for three of these credentials.

| Credential | Where the guide says it belongs |
|---|---|
| S2S OAuth access token | REST calls, with S2S as the correct grant for backend automation across an account |
| User OAuth access token | REST calls, with User OAuth as the correct grant when acting on behalf of users |
| SDK JWT/signature | SDK join flows, together with product-specific tokens in some cases |

The division between REST and SDK credentials is offered as a rule of thumb. REST calls "generally" require OAuth access tokens, and whether the token should be S2S or user-based depends on the endpoint. A join flow in an SDK calls for the SDK JWT/signature, and only some cases add a product-specific token.

Choosing between the two OAuth grants by purpose does not finish the check. The guide warns that some endpoints are not usable with some token types. A developer who has picked S2S for account-wide automation, or User OAuth for acting on a user's behalf, should still validate that the particular endpoint supports that app type.